How much can an organization spend on the Claude API in one calendar month? A budget of $300 USD fits under the lowest ceiling, $500 USD, which belongs to the Start tier. A $5,000 USD budget exceeds both that figure and the $1,000 USD ceiling of the Build tier, yet sits well under the $200,000 USD ceiling of the Scale tier. These per-tier maximums are called monthly spend caps.